**What the event stream shows when the budget cap is reached**

Reaching the budget cap pauses a Claude Managed Agents session, and the pause is visible at two levels. The session reports it with `session.status_idle`, and the primary thread reports it with `session.thread_status_idle`, whether or not the session has subagents. One thing stays invisible. If the client tries to interrupt the agent at this point, the request is accepted but ignored, and no `user.interrupt` shows up in the events afterward.